An engineer on a warehouse inventory assistant logs token counts for every Claude call. She now wants an extra column showing where each call was processed, and her draft simply copies the value her code sent. That leaves a blank whenever a request sent nothing and relied on the workspace default.

The Messages API reports the answer itself. The response's `usage` object includes an `inference_geo` field indicating where inference actually ran:

```json
{
  "usage": {
    "input_tokens": 25,
    "output_tokens": 150,
    "inference_geo": "us"
  }
}
```

With the Python SDK, she reads it from the response object:

```python
response = client.messages.create(
    model="claude-opus-5-6",
    max_tokens=1024,
    inference_geo="us",
    messages=[{"role": "user", "content": "List low-stock items: ..."}],
)
print(f"Inference geo: {response.usage.inference_geo}")
```

The field sits beside `input_tokens` and `output_tokens`, so her existing logging step can record all three. The `inference_geo` request parameter shown here requires a Claude 4.6 or later model.